**Will my executor mistake half a plan for a whole plan?**

*Slightly worried. I capped the advisor's output in the Claude API advisor tool. If the advice stops at step three of six, is the main model left with no sign that anything is missing?*

It gets a sign. When the advisor's output reaches the `max_tokens` value in the advisor tool definition (beta), a truncation note is appended to the advice that the executor sees. The executor is the request's top-level model, which does most of the generation.

```json
{
  "type": "advisor_20260301",
  "name": "advisor",
  "model": "claude-opus-5-5",
  "max_tokens": 1024
}
```

Your application has its own signal: the result block carries `stop_reason: "max_tokens"`. The cap applies per call and counts the advisor's thinking as well as its text.